**Questions developers ask in their first week with Claude Opus 5.6**

*Can I see the system prompt that Claude Opus 5.6 runs with on claude.ai?*

Yes. A system prompt is the set of instructions a model receives ahead of the conversation. The one that Claude Opus 5.6 uses on claude.ai and in the Claude apps is public: Anthropic publishes it in the Claude Platform release notes, among the system prompts.

*Where do I check whether a request setting will be rejected?*

Open the migration guide for Claude Opus 5.6 and go to "Request requirements." It deals with settings that can come back as a 400 error. Among them are prefill, where the request supplies the beginning of the reply; forced tool use, where the request obliges the model to call a tool; and sampling parameters, which adjust how tokens are chosen.

*My chat app lets users correct a message they sent earlier. Is that safe with `claude-opus-5-6`?*

It can break a request. Thinking blocks are the pieces of a response that contain the model's thinking. If the app changes an earlier turn and also sends thinking blocks back, Claude Opus 5.6 can return a 400 error. The topic to study is called preserved thinking, which explains why such edits can be refused.

*Could I avoid that by switching thinking off?*

Not on this model. Adaptive thinking is always on in Claude Opus 5.6. What you control is its depth, through the effort parameter, whose default on the Claude API is `medium`.